A revenue operations lead at a software company needs to invoice customers for the month. Afterwards she will have to explain to her controller why certain contracts produced no invoice.

The Arfiti plugin for Claude provides the `arfiti-billing` skill for this. Working through the MCP tools, it runs billing for one legal entity in the Arfiti finance system and gets the usage that the billing is missing. According to the plugin's listing, it runs the governed billing operation and then reads the outcome: which contracts were billed, which were skipped, which were held, and the reason in each case. Those reasons are what the lead needs for her controller. The skill's scope is one legal entity, so she applies it to the specific entity whose customers she is invoicing.